Recruiters at an executive search firm never adopted claude.ai projects; they open a fresh chat for each role. The firm's developer was about to create placeholder projects just so that spending could be split by client.

Placeholder projects aren't needed. A Usage and Cost Analytics API report can include chat and session tags, which label chats and Claude Code or Cowork sessions outside projects. It shares its prerequisites with a report by project tag: access, a tag key (the tag's name, such as `cost_code`), and an Analytics API key. Tagged projects, however, are optional, so the firm can report without any.

The firm also needs a tag that members can add to chats and sessions, which an owner allows on the claude.ai tags page. Availability is limited to eligible Claude Enterprise organizations, and the reports are in beta.